`cache_control`, the marker used for prompt caching on the Claude API, can be added to a tool result even when the SDK tool runner (beta) manages the loop. The runner lets you mutate a tool result before it is sent back to Claude, and adding `cache_control` at that point is one use of the hook. Transforming the tool's output is another use of the same hook. Neither requires dropping to a manual agentic loop.